# Troubleshooting: an MCP Inspector CLI run fails before returning a result

Start with the exit code, then read the `code` field in the JSON error line that the MCP Inspector CLI writes to stderr.

**Exit `1`.** Usually the command line was refused (`usage`). Look for a malformed or wrongly typed `--tool-arg`, invalid JSON, a flag that is missing, unknown or in conflict with another, or an unsupported URL scheme. The code `error` means something unexpected broke. A refusal that has a more specific name keeps it, such as `store_unavailable` (the secret store is unreadable) or `events_unsupported`.

**Exit `3`.** Authentication failed or is required, and the code says how:

- `auth_required`: a 401 or 403, or an SDK authorization error.
- `oauth_error`: the authorization server returned an OAuth error, such as a declined consent or `invalid_grant`.
- `oauth_timeout`: the OAuth callback did not arrive before the deadline.
- `step_up_declined`: a step-up was declined.
- `insufficient_scope`: a re-authorization still lacks the required scopes.

**Exit `4`.** The server was unreachable because of DNS, a refused connection, a timeout or `fetch failed`. With `--server-card`, which connects from a Server Card document describing a remote server, this exit also covers a card that couldn't be fetched (`server_card_unavailable`).

**Exit `12`.** The destination guard refused a URL (`fetch_refused`): a link-local or cloud-metadata address, a non-http(s) scheme, or a redirect it won't follow. In contrast to exit `4`, running the command again gives the same result.

**Exit `14`.** A stdio server never came up (`server_exited`). Either its command couldn't be spawned, or the process exited before answering. Scroll above the JSON line, because the server's own stderr is printed there and holds the diagnosis.